**Our firm keeps everything in Referent. If I add the Referent plugin to Claude, is it only good for client and contact records, like a basic CRM lookup?**

No, its reach is wider than client records. According to its Claude marketplace listing, the Referent plugin connects Claude over MCP to seven areas of a law firm's workspace: clients, matters, tasks, time tracking, calendar, documents, and billing. That covers the financial side of a practice, such as time and bills, as well as the working side, such as tasks, the calendar and documents held on a matter.